While updating the office's network diagram, an engineer draws an arrow from staff laptops to an Anthropic server and another from that server to Microsoft. He assumes this is how Claude fetches a person's mail and files.

That drawing is wrong for the Microsoft 365 connector in Claude Desktop under Claude for Government. The connector runs locally on each member's machine. A member signs in with their own Microsoft account, and Claude Desktop calls Microsoft Graph, the interface to Microsoft 365 content, directly from the device. Those calls and the member's sign-in tokens stay between the device and Microsoft and never pass through any Anthropic service. The arrow for them runs straight from laptop to Microsoft.

One more path belongs on the diagram. Content that Claude reads into a conversation, such as an email it summarizes, is then handled like anything else the member sends to Claude.